At a catering company, an agent turns an event order into prep lists and allergen labels. So far the developer has asked it to repeat each finished document in its final message, then cut the text apart with string matching.

Claude Managed Agents offers a direct route through the Files API. The agent saves its documents to `/mnt/session/outputs/`, and collection takes two steps: list that session's files, then download each one by ID.

```ts
// Step 1: files this session wrote to /mnt/session/outputs/
const outputs = await client.beta.files.list({
  scope_id: session.id,
  betas: ["managed-agents-2026-04-01"],
});

// Step 2: repeat for each listed file's ID
const response = await client.beta.files.download(id);
```

In this TypeScript code, `scope_id` restricts the list to what that session wrote in the outputs directory, and the call includes the `managed-agents-2026-04-01` beta value. Each `download` returns a `Response`.